# Self-test: reading events from a self-hosted Claude Managed Agents session

These questions concern a Python SDK program that sends a message to a session on a self-hosted Claude Managed Agents server and loops over the session's event stream. Try each one before reading its answer.

**1. The program calls `client.beta.sessions.events.send(session_id, events=[...])` and afterward enters `with client.beta.sessions.events.stream(session_id) as stream:`. What is wrong?**
The order is reversed. A stream carries only what happens after it opens, so the `send` call belongs inside the `with` block.

**2. Which event holds the agent's reply?**
The reply arrives in `agent.message` events. Iterate over `event.content` and print `block.text` for each block whose `type` is `"text"`.

**3. Should the loop exit on `session.error`?**
It should not. Print `event.error.message` when an error is present, and read on. The server is able to retry a model call that failed, so the turn may still finish.

**4. Which two events end the loop?**
One is `session.status_terminated`. The other is `session.status_idle`, provided that `event.stop_reason.type` is not `requires_action`.

**5. The agent has a custom tool, and an idle event reports `requires_action` for a call to it. Is waiting enough?**
No. That stop reason marks a pause for a tool call. For a custom tool call, as for a request to confirm a tool call, your code is the only party that can respond.

**6. The stream closed after a long silence. Does that prove the agent finished?**
It does not. Your server can close a stream once 10 minutes pass without events, and it can do so while the agent is still busy. A plain `for event in stream:` loop will not reconnect.